eSentire, whose Atlas platform uses Claude for autonomous threat investigations, saw few attacks spread or encrypt data, according to Anthropic's customer case study. Across nearly two million protected endpoints, attackers achieved lateral movement to a second device in fewer than 0.5% of incidents. Ransomware encrypted files in less than 0.04%. The case study states that every one of those cases was detected.